# Decision guide: Modal or Kubernetes for a Claude Agent SDK agent

Once a Python Claude Agent SDK agent runs in a Docker container, the Claude Cookbook recipe "Hosting your agent" offers two further homes for it: Modal (tier 2) and Kubernetes (tier 3). The container image and the HTTP interface are identical in both, so this is a choice about operations and involves no rewrite of the agent.

**Choose Modal when you want a URL without running infrastructure.** The recipe launches the existing Dockerfile with `modal.Sandbox`. You receive a public HTTPS address, the sandbox scales to zero, and there are no servers to manage. The trade-off is exposure: anyone who obtains an unprotected URL can run up your Anthropic API bill, and the recipe's only protection is a per-deploy bearer token.

**Choose Kubernetes when you need to own the infrastructure.** Tier 3 targets multi-tenant production, regulated environments, and any case that calls for full control over networking, isolation and cost. What it adds is machinery around the container, including two pieces that shape how conversations run:

- *Pod-per-session routing.* Requests travel gateway → Redis → pod, so every session (one conversation) has its own blast radius.
- *A standby pool.* Pre-warmed pods wait for new sessions, which therefore avoid cold-start latency.

| Your situation | Tier |
|---|---|
| You want a callable endpoint and traffic is often zero | Modal |
| A single bearer token per deploy is enough auth | Modal |
| Several tenants share a production service | Kubernetes |
| Each conversation should run in its own pod | Kubernetes |
| You need control over networking, isolation and cost | Kubernetes |

Picking Kubernetes also means that you operate the cluster, the gateway and Redis yourself.